**Q: Our prompts measured around 85K tokens on Claude Haiku 4.5. What rate should I put in the cost forecast for Claude Haiku 5.5?**

Probably the higher of its two rates. Claude Haiku 5.5 is priced by prompt length: $0.10 / $0.50 per MTok (million tokens) when the prompt is 100K tokens or fewer, and $0.50 / $2.50 above that, five times as much.

An 85K prompt looks as if it's safely under the line, but Claude Haiku 5.5 uses a newer tokenizer that counts the same text as about 30% more tokens. Multiplying 85K by 1.3 gives roughly 110K, which is past the 100K threshold. Since 30% is an approximation, base the forecast on token counts from Claude Haiku 5.5 itself.